# Code Review: A macOS Setup Script for a Managed Agents Worker

A teammate proposed this script to prepare a Mac for a self-hosted Claude Managed Agents (beta) worker, the process that mounts a session's memory stores under `/mnt/memory`. It was meant to run before every worker start.

```bash
sudo mkdir -p /System/Volumes/Data/mnt/memory && sudo chown "$USER" /System/Volumes/Data/mnt/memory
printf 'mnt System/Volumes/Data/mnt\n' | sudo tee -a /etc/synthetic.conf
```

**Line 1 is right.** The data volume is writable while the root volume is not. Note that `$USER` names whoever runs the script, so substitute the worker's username if the two differ.

**The separator on line 2 is wrong.** `/etc/synthetic.conf` needs a tab between its columns, and `\t` writes one:

```bash
printf 'mnt\tSystem/Volumes/Data/mnt\n' | sudo tee -a /etc/synthetic.conf
```

**The append must happen once.** Each run adds another line, so this command does not belong in a start-up script. Inspect the file beforehand with `cat -et /etc/synthetic.conf`, which displays tabs as `^I` and line ends as `$`. A line reading `mnt^ISystem/Volumes/Data/mnt$` means the step is done. Any other line starting with `mnt` means something else on the Mac defines `/mnt`, and you should stop. If the last line has no `$`, end it with `echo | sudo tee -a /etc/synthetic.conf`. An empty or missing file is fine, since the append creates it.

**The link is never created or checked.** Add these commands, which avoid a restart:

```bash
sudo /System/Library/Filesystems/apfs.fs/Contents/Resources/apfs.util -t
ls -ld /mnt /mnt/memory
```

Expect `/mnt -> System/Volumes/Data/mnt` and the worker's user as owner of `/mnt/memory`.

**Keep the path.** Another location works if the `synthetic.conf` line matches it, but Anthropic tested only this one, on macOS 26.7.1 with the `ant` CLI worker.